When should a wedding-planning assistant condense its chat? Its current trigger looks only at input tokens, and a couple who pasted a huge guest list in the first message tripped it when there was nothing older to summarize.

The Python example for keep-tail compaction on the Claude API (beta, header `compact-2026-09-04`, shown on `claude-opus-5-6`), which summarizes older turns and keeps the last `KEEP_TURNS` verbatim, handles both points:

```python
conversation_tokens = response.usage.input_tokens + response.usage.output_tokens
if conversation_tokens > COMPACT_AT_TOKENS and KEEP_TURNS < turn < len(QUESTIONS):
```

Output tokens are added because the next request sends the reply too. `COMPACT_AT_TOKENS` belongs near the real input budget; the example's value of 2000 is low only so that a short conversation compacts. `turn` counts turns from 1, and `KEEP_TURNS < turn` ensures that the conversation has more turns than are kept, so the older part is never empty. `QUESTIONS` is the example's scripted list of prompts.